A campsite-booking assistant built on Claude has just been scored unmodified. The cases set aside for study pass at 48 percent while the held-back cases pass at 85 percent, a gap wider than the noise for a set that size. The developer is tempted to start editing prompts anyway.

The eval hill-climbing workflow (`/claude-api hillclimb`) places a check at this point. After the baseline run, the mean of train (the cases the change-proposing analyzer reads) and the mean of test (the cases it never opens) should agree within noise. When they don't, the split is re-drawn before round 1, again at random and stratified by `tags[0]`. Once the split is chosen, she records its IDs in `_state.json`, fixes it, and leaves it unchanged through the later rounds.